**Context editing skips async calls**

Context editing is supported with async tools in the Claude Messages API, but its `clear_tool_uses_20250919` edit never removes an async call or any of that call's results, even once the call has ended. What remains can hold the prompt above an `input_tokens` trigger, which is the default trigger. Each new ordinary result can then cause an older one to be cleared, and every clearing invalidates the prompt cache. Setting `clear_at_least` makes the edit clear in larger batches.